**A delay that repeats with every call**

An agent on the Claude API may send the same block of text again and again as it works. Whenever that block goes out without being served from the prompt cache, the model's first token arrives later, and this happens on each call that carries it. The measure affected is time to first token, abbreviated TTFT. The rule behind it is that every uncached input token adds to TTFT, which is why giving the model less to read can shorten this wait.